Tomás, the only systems administrator at a shipping brokerage, has an XML file saved on his laptop and cannot work out where in Microsoft's admin site to put it. The file is the manifest for Claude for Outlook, the add-in that puts Claude in the Outlook inbox and calendar. He downloaded it from `https://pivot.claude.ai/manifest-outlook.xml` because the store deployment did not work for his company.

The upload happens in the Microsoft 365 Admin Center at admin.microsoft.com:

1. Go to Settings, then Integrated apps.
2. Select Upload custom apps, then Office Add-in.
3. Choose the option to upload a manifest file from your device.
4. Select the downloaded file and upload it.

The upload does not complete the job. Tomás still has to choose who receives the add-in, select Finish deployment, and grant Microsoft Graph admin consent.